**Log in**, the button in the Claude for Microsoft 365 pane, starts sign-in to Claude for Government. Selecting it does two things: the pane shows a short code, and the Claude for Government sign-in page opens in the user's default browser. If the browser doesn't open, the user selects **Continue in browser** under the code. Claude for Microsoft 365 is an Office add-in for Excel, Word, and PowerPoint, in early access in Claude for Government.